# Prompt injection and the agent threat model

A conventional program follows code paths that were fixed when it was written. Claude Code and applications built on the Agent SDK work differently: they execute code, access files and interact with external services for the user, and they generate their actions dynamically from the context and the goal. This flexibility makes them useful, and it has a consequence. Whatever the agent processes, whether a file, a webpage or user input, can influence what it does. The effect is sometimes called *prompt injection*, meaning instructions embedded in content that the agent handles.

A repository's README is the simplest illustration. If the README contains unusual instructions, Claude Code might fold them into its actions in ways the operator never anticipated.

## Two sources of unintended actions

The threat model for these deployments names two causes:

1. **Prompt injection**, where instructions arrive inside processed content.
2. **Model error**, where the model itself makes a mistake.

Claude models are designed to resist this, and the model overview and the system card for the model being deployed give the evaluation details. Defense in depth, the practice of layering several controls, remains good practice even so.

## How much security is enough

Maximum security is not a requirement for every deployment. A developer who runs Claude Code on a laptop has different needs from a company that processes customer data in a multi-tenant environment. The available options form a range. At one end are the security features built into Claude Code, and at the other are hardened production architectures that use isolation, credential management and network controls. An operator chooses the point on that range that fits the situation.